A paralegal at a manufacturer was asked which termination wording currently governs a supplier relationship. The original contract had been amended four times, and she did not want to piece the answer together by hand across five documents.

The amendment-history skill in the Commercial Counsel plugin, from Anthropic's claude-for-legal repository, handles this kind of question. It is invoked as follows, with the contract files in place of the bracketed argument:

```
/commercial-legal:amendment-history [file(s)]
```

The skill does one of two jobs. It summarizes how a contract has changed across its base agreement and all amendments, or it traces a specific provision to its current controlling language. Her question is the second kind, so she would supply the base agreement with its amendments and have the termination provision traced. The result is a draft that an attorney reviews and verifies.